To raise a cap before people get stopped mid-task, a Claude Enterprise admin needs advance warning. For an org-level spend limit, the warning comes twice, first at 75% and again at 90%, in the form of spend-threshold alerts sent to admins. A shared group pool produces four notifications, at 50%, 75%, 95% and 100%, and these go to billing admins. That second set of alerts is sent by pooled group budgets themselves, apart from the org-level ones.